**My Claude Code mod test died with `timed out after 5000 ms`. What sets that limit?**

That is the default timeout in the `claude-code/testing` test kit. Each test gets 5000 milliseconds, and one that runs longer fails with an error like the one you saw. To change the limit, set `timeoutMs`, in milliseconds, in the object that goes between the test's name and its body:

```typescript
import { expect, test } from 'claude-code/testing'

test('a slower check', { timeoutMs: 10000 }, async ($, on) => {
  // This test has 10 seconds
})
```

If the time goes to waiting on your mod's `$.clock` timers, use `mock.clock(on)`. It gives the test a clock that it moves forward itself, so the test doesn't have to wait.